An admin screen for an event-ticketing platform has a toggle labeled "reason before replying," and the product manager wants it to apply to every Claude-powered feature. Some features call the Messages API, while the refund-investigation feature runs on Managed Agents. The developer needs to know whether one toggle can govern both.

It cannot, because control over thinking, Claude's working-out before an answer, differs by product. In the Messages API, thinking is on by default and the request has a `thinking` field. Sending `thinking: {"type": "disabled"}` turns it off on models that accept that value, and setting `thinking` turns it on where it is off by default. Managed Agents keeps thinking always on and sets the thinking configuration itself. The toggle should therefore cover only the Messages API features. For the agent, the available adjustment is effort, set on the agent's model.